A meal-planning app keeps a separate collection of remembered preferences for each household's agent. The signup service creates the collections, and an admin tool browses and retires them. Both currently share one broad role, which the developer wants to split.

These collections are memory stores in Claude Managed Agents. On Claude Platform on AWS, their top-level routes each have an AWS IAM action:

| Route | Action |
| --- | --- |
| `POST /v1/memory_stores` | `CreateMemoryStore` |
| `GET /v1/memory_stores` | `ListMemoryStores` |
| `GET /v1/memory_stores/{id}` | `GetMemoryStore` |
| `POST /v1/memory_stores/{id}` | `UpdateMemoryStore` |
| `POST /v1/memory_stores/{id}/archive` | `ArchiveMemoryStore` |
| `DELETE /v1/memory_stores/{id}` | `DeleteMemoryStore` |

The signup role receives `aws-external-anthropic:CreateMemoryStore`. The admin role receives `ListMemoryStores`, `GetMemoryStore` and `ArchiveMemoryStore` under the same prefix, plus `DeleteMemoryStore` if it must delete stores.